**Does Claude Platform on AWS come with its own special dashboard? And how can I tell that I'm looking at my AWS-billed organization?**

It uses the standard Claude Console at platform.claude.com. You enter it by signing in from the AWS Console, and the Claude Console then scopes itself to your Claude Platform on AWS organization.

To confirm where you are, check the bottom-left of the sidebar, where an **Account managed by AWS** indicator appears after that sign-in. From there you get usage analytics, cost breakdowns, rate limit visibility, and workspace management, along with pages for files, Agent Skills, batch jobs, and Claude Managed Agents resources such as agents, sessions, and environments.